To keep spending predictable, the builder of a test-suite generator set a tight ceiling on how much Claude may write per turn. Now some generated files end halfway through a function, and the responses show:

```
stop_reason: max_tokens
```

On the Claude API, this stop reason means the attempt reached the output cap set by the `max_tokens` parameter. When attempts end this way, raise `max_tokens` to 64,000.

Two measurements support that value. In Anthropic's tests, only 7 of about 18,000 turns were longer than 64,000 tokens, and cost per solved task did not rise. These results are Anthropic-internal and directional, not guarantees, so the builder should track cost per finished test file on this workload after making the change.